A chief operating officer at a mid-sized biotech is preparing a board slide. She suspects that many companies in her industry want AI agents but that far fewer feel able to adopt them, and she needs a published number to show it.

Deloitte's 2026 State of AI in the Life Sciences and Healthcare Industry report has one. As cited in Anthropic's Enterprise AI Transformation Guide for Life Sciences, it found that 72 percent of healthcare and life sciences companies planned to deploy agentic AI in the next two years, while only 34 percent felt highly prepared to adopt it.

On her slide she can place the two figures side by side, credit them to Deloitte's 2026 report, and label them accurately: 72 percent describes plans over a two-year window, and 34 percent describes how prepared companies said they felt.